A platform engineer at a media company is building a chat notification for budget owners. When someone asks for a bigger spending cap, the message should include spending figures, and he needs to know which keys hold them.

Get Spend Limit Increase Request, a beta organization endpoint of the Claude API, returns the figures in `spend_summary`, which is live for the requester at the request's period while the request is `pending`. In the example response, `spend_summary` contains nine fields: `actor`, `amount`, `auto_raise`, `currency`, `period`, `period_to_date_spend`, `scope`, `source` and `spend_limit_id`.

He retrieves the request with `GET /v1/organizations/spend_limit_increase_requests/{spend_limit_increase_request_id}` and puts `amount`, `period_to_date_spend`, `currency` and `period` into the message. The fields `actor`, `auto_raise`, `scope` and `source` are nested objects in the example, so he reads into them when he needs their contents.